Comparing `e.type` in an `if`/`elif` chain is a Claude API Python SDK pattern for separating rate limiting from overload. The handler catches `anthropic.APIStatusError`, the class for non-2xx responses, and tests its error type string. `"rate_limit_error"` is HTTP 429, retryable except when it comes from a monthly spend cap, and `"overloaded_error"` is HTTP 529, which is retryable.

```python
except anthropic.APIStatusError as e:
    if e.type == "rate_limit_error":
        ...  # handle rate limiting
    elif e.type == "overloaded_error":
        ...  # handle overload
```